**Reference: tool names in the Enrichley plugin for Claude**

Enrichley is a Claude marketplace plugin for B2B (business-to-business) leads. The tool names below all begin with `enrichley_`, and most follow a pattern of action plus feature.

**Discovery and preview.** Two features, Company Lookalike (which finds similar companies) and People Search (which finds decision-makers), have the same three kinds of tool.

| Kind | Company Lookalike | People Search |
|---|---|---|
| Create discovery | `enrichley_create_company_lookalike_discovery` | `enrichley_create_people_search_discovery` |
| Preview | `enrichley_preview_company_lookalike` | `enrichley_preview_people_search` |
| Confirm paid preview | `enrichley_confirm_paid_company_lookalike_preview` | `enrichley_confirm_paid_people_search_preview` |

**Prepare and run.** Three features have a matching pair of tools, the third being Email Finder, which finds and verifies work emails.

| Feature | Prepare | Run |
|---|---|---|
| Company Lookalike | `enrichley_prepare_company_lookalike_run` | `enrichley_run_company_lookalike` |
| People Search | `enrichley_prepare_people_search_run` | `enrichley_run_people_search` |
| Email Finder | `enrichley_prepare_email_finder_run` | `enrichley_run_email_finder` |

**Account, jobs and reference.** A further group is not named after any one feature:

- Account and context: `enrichley_get_account_status`, `enrichley_get_business_context`
- Jobs: `enrichley_list_jobs`, `enrichley_get_job_status`, `enrichley_get_job_metadata`
- Results and guidance: `enrichley_get_result_schema`, `enrichley_get_download_instructions`, `enrichley_get_usage_guide`

Enrichley's listing also names `enrichley_list_business_context_profiles`, `enrichley_list_company_lookalike_discoveries`, `enrichley_list_people_search_discoveries` and `enrichley_search_company_lookalike_cities`.